**Budget memo: what Enterprise Frontier Safeguards adds to the cloud bill**

To: Finance
Re: Enterprise Frontier Safeguards (EFS), in beta, on Claude Models on Google Cloud (Anthropic managed)

Anthropic charges nothing for EFS. The spending shows up on the cloud provider's invoice, because EFS uses a Google Cloud Storage bucket in our own account. The provider bills for:

- storage
- reads and writes
- key operations
- network transfer, where it applies

Network transfer needs a closer estimate. Anthropic reads from and writes to the bucket from Anthropic's own regions, and that can change what we pay for transfer. The cloud account and the bucket's region therefore have to be settled before setup starts.

After we get EFS access, a workspace configured to retain data, in our bucket or in Anthropic-managed storage, may keep copies of API requests and responses. Changing workspace or organization settings later does not remove the copies already kept.

Staff time falls on three groups. A cloud admin runs a setup file from the Claude Console, which creates the bucket and a key and grants Anthropic access. An Organization Admin connects the bucket in the Claude Console, turns EFS on workspace by workspace, and attaches any key. Our reviewers then review Safety Cases once setup is done.

Setup can't begin until we hold `roles/claude.admin` on the Google Cloud project whose organization will use EFS and the organization has EFS access. If we want to encrypt with our own key, customer-managed keys must also be turned on for the organization. Obtaining EFS access can alter settings that can't be changed back, so approval should come before that step.